**Q: I clicked Disconnect in the Claude app's Home tab in Slack, so my DMs with Claude are wiped now, right?**

No. In Claude Tag, selecting **Disconnect** removes the link between your Slack and Claude accounts, but your direct-message transcripts and the notes Claude kept for them stay. They also stay if your Claude account is deleted on a Team or Enterprise plan, or if an Owner turns off direct messages.

That data goes with the workspace you messaged Claude from. It is deleted when that workspace is disconnected from the Claude organization, when the app is uninstalled from that workspace, or when the Claude organization itself is deleted. On Slack Enterprise Grid, an uninstall doesn't always delete the workspace's data.